SEP-2085, the Model Context Protocol (MCP) proposal on succession created on 2025-12-05, covers the case in which a Lead Maintainer departs and at least one other Lead Maintainer remains. The remaining Lead Maintainer or Lead Maintainers appoint the successor, and when more than one remains they decide by majority vote. They also continue to govern until the successor is appointed. SEP-2085 describes the principle behind this rule as continuity: project governance carries on without disruption. As a Final SEP, it does not show changes made after its acceptance.